A financial modeling prompt for Claude should describe the investment opportunity and state what the firm's partners need to see. It should be specific about three things: the deal parameters, the key questions and the timeline. Deal parameters include the stake size, the entry and exit multiples, annual recurring revenue (ARR), growth and margin. Claude Academy's example prompt gives a $75M growth equity stake at 3.6x ARR entry, an exit at 7.0x in year 5, and $50M ARR growing 35% with an 18% EBITDA margin.